After deploying Claude Desktop on third-party (3P) with the offline installer and turning off automatic updates, a security analyst at a manufacturing plant still sees blocked requests to `downloads.claude.ai` from the workstations. One thing the app keeps requesting from that host is the model catalog, unless it is configured otherwise.

An offline deployment of Claude Desktop on 3P has two ways to stop those requests. The analyst's team can set `modelCatalogEnabled` to `false`, which turns the catalog off. Alternatively, they can host a mirror inside their own network and point `modelCatalogUrl` at it. With neither change in place, the app goes on asking `downloads.claude.ai` for the model catalog even though the network blocks it.